**How a single-shot `query()` ends after an error result**

A single-shot `query()` call in the Claude Agent SDK first yields an error result and then throws in TypeScript or raises in Python. `error_max_structured_output_retries` is one such result. With structured outputs, the SDK re-prompts when the agent's JSON doesn't match the schema and returns an error if validation hasn't succeeded within the retry limit. Code that requests structured output therefore puts the whole message loop inside `try`/`catch` (TypeScript, shown here) or `try`/`except` (Python).

```typescript
import { query } from "@anthropic-ai/claude-agent-sdk";

const schema = {
  type: "object",
  properties: { company_name: { type: "string" } },
  required: ["company_name"]
};

try {
  for await (const message of query({
    prompt: "Research Anthropic and provide key company information",
    options: { outputFormat: { type: "json_schema", schema: schema } }
  })) {
    if (message.type === "result" && message.subtype === "success" && !message.is_error && message.structured_output) {
      console.log(message.structured_output);
    }
  }
} catch (error) {
  console.error(`Session ended with an error: ${error}`);
}
```